To say which tunnel a new CA certificate should be registered on, a Create Tunnel Certificate request puts the tunnel's ID, a string that looks like `tnl_...`, into the URL path between `/v1/tunnels/` and `/certificates`. That path parameter is called `tunnel_id`. The endpoint belongs to the Tunnels API of the Claude API, which is in research preview.